One helper called `save_note(path, text)` handles every write in an aquarium-care app, both first-time tank profiles and later corrections. The developer wants to connect it to what the app's agent remembers on Claude Managed Agents, and finds that a path alone doesn't cover both cases.

A memory store (public beta, `agent-memory-2026-07-22` header) keeps text files across sessions and has two write operations with different addressing. `memories.create` is addressed by path and makes a new memory. `memories.update` is addressed by the `mem_...` ID and mutates an existing one. In Python:

```python
mem = client.beta.memory_stores.memories.create(
    store.id,
    path="/tanks/reef_1.md",
    content="Feed twice a day.",
)

client.beta.memory_stores.memories.update(
    mem.id,
    memory_store_id=store.id,
    content="Feed once a day.",
)
```

The helper should be split in two, with the app keeping the returned ID for corrections. A second `create` on the occupied path would return `409` (`memory_path_conflict_error`).